**Q: On Windows, `claude purge` exited with status 1 and my Claude Code data is still there. My `~/.claude` folder is linked to a network share, if that matters.**

It does matter. Claude Code 2.1.345 (December 10, 2026) changed `claude purge` on Windows so that, in a few setups, it leaves data in place and exits with status 1. Having `~/.claude` linked to a network share is the example the release notes gave, so what you saw is expected. Read the command's output, which lists what you need to delete by hand, and remove those items yourself. If a script runs `claude purge`, treat status 1 as a sign that data may remain.